Every Monday, a property manager named Dele clicks through screen after screen to learn where move-in checklists stand and who on his team is involved. He would rather ask in plain language and then act on the answer. His company tracks this work in Process Street.

The Process Street integration on the Claude marketplace addresses that need. According to its listing, it lets users ask questions about five kinds of Process Street data: workflows, runs, tasks, users and data sets. The listing adds that users can "take action on them safely," so the integration is described as going beyond answering questions. That statement about safety is the listing's own claim. Dele would start with the "Add to Claude" link on the Process Street listing at claude.com.